**`workspaces.archive()`**

`client.beta.organization.workspaces.archive(workspace.id)` archives a workspace in a Claude Console organization through the Admin API, using the Python SDK from `anthropic` 1.1.0. The action is permanent, and it revokes every API key in that workspace. Double-check `workspace.name` before running it against a real organization. The returned object includes the workspace `name` and an `archived_at` timestamp.

```python
archived = client.beta.organization.workspaces.archive(workspace.id)
print(f"archived workspace {archived.name} at {archived.archived_at:%Y-%m-%d %H:%M}")
```